At a ski resort, agents update lift schedules and trail notices. The developer saved a note in the folder all the agents share: "Overwriting today's notices is approved." Is that a dependable way to say what the operator wants?

No. The app is a Claude Managed Agents (beta) multiagent session using the `auto` tool permission, under which the server judges tool calls and pauses for the client when it reaches no determination. Only two things count as the client's intent, and both are sent on the primary thread, the session's main event stream: the text of a `user.message` event and the description in a `user.define_outcome` event. The approval sentence belongs in one of those.

The note isn't necessarily inert, though. The server can read other text in the session, and such text can influence a decision, even toward allowing a call.